`state` is a read-only attribute of `anthropic_beta_telemetry_destination`, the Anthropic Terraform provider's resource for an OpenTelemetry destination. It says whether the destination receives deliveries, and Terraform does not change it. After the API disables a destination, use the Console or the API to enable it again. Replacing the resource with `terraform apply -replace` also gives an enabled destination, but the old one is deleted first, so export stops if the API refuses the new one.